What exactly is being managed when an attestation activity from the Anthropic Compliance API becomes an Entity Management event (class 3004) in Open Cybersecurity Schema Framework (OCSF) 1.6.0? The answer is the organization's attestation for a security control. Your pipeline identifies it by copying `control` from the `org_security_control_attestation_updated` activity, without changes, into `entity.uid`. Two constants then describe its kind: `99` (Other) goes in `entity.type_id`, and the string `Security control attestation` goes in `entity.type`.